**Picking a block type for a stored photo**

Suppose a product photo is already stored through the Files API and a request to `claude-opus-5-5` or `claude-haiku-4-5-20251001` should include it. Both models, like every Claude model, can use the Files API. The Messages API request names the photo by its `file_id` instead of sending the bytes again. Of the three blocks that take such an ID (`document`, `image` and `container_upload`), a `document` block is wrong here, since a file type that doesn't match its block type returns a 400 error. The photo belongs in an `image` block.